**I'm new to our clinic and still learning the legal-clinic plugin. I assumed every summary from the `status` skill gets flagged for the supervisor, whoever it's written for. Is that right?**

No, flagging depends on the reader. In the `status` skill of Anthropic's legal-clinic plugin (from the claude-for-legal repository), a client-facing update is usually a flag trigger, meaning it gets marked for supervision, because it is client communication. An internal status summary gets no flag, and the skill's reason is that the document is going to the supervising professor anyway. In practice, `/legal-clinic:status client` will usually produce a flagged draft and `/legal-clinic:status internal` will not. The routing follows the clinic's `CLAUDE.md` config file for the plugin.